**Q: Our team keeps its tests in Qase, and a colleague suggested the Quality Supervisor plugin for Claude. I assumed it only sorts out failed tests. Is that all it does?**

No, failure triage is one of seven areas. According to its Claude marketplace listing, Quality Supervisor covers:

- coverage gaps
- failure triage and root-cause
- flakiness vs. regression
- release-readiness gating
- a visual quality pulse for any period
- branch impact analysis with a regression checklist
- linking autotests (automated tests) to Qase cases by meaning

The listing says that this work is driven through the Qase MCP server and that Qase is the system of record.